One article fetched, analysis finished: a Claude Messages API response for that case records both outcomes. In an example response, the completed analysis goes with a `stop_reason` of `end_turn`. The single fetch is counted in `usage`, beside `input_tokens` (25039 in the example) and `output_tokens` (931). It appears there as `"server_tool_use": {"web_fetch_requests": 1}`, so the number of web fetch requests is read from `web_fetch_requests`.